**Q: I'm new to MCP Events. What are the trade-offs between webhook, push and poll, and what does each one need from my client?**

The non-normative client SDK guidance in SEP-3415 (MCP Events extension, created 2026-10-05) describes them in order of preference.

Webhook is picked when your client has `WebhookConfig` set and the server lists webhook for that event type. Latency is low, and no persistent connection is tied up.

Push is picked when the server lists it and the transport supports streaming, meaning stdio, or HTTP when webhook is not configured. Latency is also low, but you have to hold a connection open.

Poll comes last. It needs no server state and no persistent connection, because the client simply asks for new events with `events/poll`.